Three habits protect the credential of a job that gathers Claude token usage and cost through the beta Usage and Cost Analytics API with an Admin API key. First, issue the job a key of its own. Second, put that key in a secrets manager. Third, rotate it on a regular basis. When the credential is a Console Admin API key, the third habit can be enforced by setting a key expiration at creation time.